**Do TTLs retire list_changed notifications in MCP?**

*A colleague told me that once MCP results carry a TTL, notifications like `notifications/tools/list_changed` are gone. Should I rip out my notification handling?*

Your colleague has it wrong. SEP-2549, the Final Model Context Protocol (MCP) proposal created 2026-04-09, treats the TTL (time-to-live, a hint about how long a response stays fresh) as a supplement to server-push notifications. It does not replace them. The two mechanisms can coexist, so a server can attach a `ttlMs` value to its `tools/list` result and still push `notifications/tools/list_changed`. Nothing in that design calls for removing notification handling. Since the SEP is a historical record, confirm current requirements in the MCP specification.